**Letting Claude write formulas without a recalculation after each one**

Every change in Excel normally triggers a recalculation of dependent formulas. For a large formula job with Claude for M365, you can hold that off until the end. While it is paused, displayed results are stale, so press F9 once Claude finishes, have Claude verify the formulas, and then restore automatic calculation with Calculation Options, Automatic. The pause itself is set before you ask for the changes: Formulas tab, Calculation Options, Manual. On the desktop, all open workbooks are affected.